**Stopping an agent that other agents delegate to**

If a code-review agent serves as a subagent for two coordinators, one pause request won't fully stop it. A self-hosted Claude Managed Agents server leaves both coordinators' sessions unpaused, so calls by the reviewer can begin or complete even at `paused`, and each coordinator's sandbox can retain access. Listing the reviewer's sessions shows none of this work. To find the coordinators, check which sessions include the reviewer in `agent.multiagent`, spelled `Agent.Multiagent` in the C# and Go SDKs, and then pause each of those coordinators as well.